**Q: I keep seeing Moody's Credit MCP mentioned by colleagues who use Claude. In one or two lines, what is it supposed to be for?**

Credit analysis is its purpose. In the words of its Claude marketplace listing, Moody's Credit MCP "powers AI applications and analytics workflows with GenAI-ready data and research needed for comprehensive credit analysis." Two kinds of use are named there, AI applications and analytics workflows, and two kinds of material are supplied to them, data and research. The term "GenAI-ready" is the listing's own description of that material.